**What does the request look like when Claude hits my token endpoint during auto-connect? JSON?**

It's form-encoded. In Enterprise Managed Auth, the auto-connect feature for connectors on Claude Team and Enterprise plans, Claude sends a `POST` to your authorization server's token endpoint with a signed JWT called the identity assertion. This example leaves out client authentication:

```http
POST /token HTTP/1.1
Host: auth.example.com
Content-Type: application/x-www-form-urlencoded

grant_type=urn:ietf:params:oauth:grant-type:jwt-bearer
&assertion=eyJhbGciOi...
&client_id=your-registered-client-id
&scope=read%20write
&resource=https://mcp.example.com
```

The `assertion` parameter carries the JWT, and `client_id` identifies the client that Claude is registered under. Claude doesn't follow redirects on this request, so the endpoint that you publish as `token_endpoint` has to answer it directly.